Rolling a conversation back from Claude Fable 5.2 to Claude Fable 5.1 succeeds with a 200, yet Claude Fable 5.1 answers without the reasoning that Claude Fable 5.2 produced. Neither value of `prefix_mismatch_behavior` turns this into an error. Every model that predates Claude Fable 5.2 and Claude Mythos 5.2, Claude Opus 5.5 and refusal-fallback models included, is unable to read their thinking blocks. The Claude API drops those blocks for the request under the reason `model_binding_mismatch`.